**What does Claude Code do if it can't download our org's settings at launch? I figured it always starts anyway.**

It depends on the cache. By default, when the startup fetch of server-managed settings (Team and Enterprise configuration from Anthropic's servers) fails, the CLI carries on with cached settings that haven't expired, with some exceptions. Values withheld pending server confirmation, such as cached proxy and credential variables, stay withheld until a fetch succeeds.

With an expired or missing cache, a developer on a saved Team or Enterprise claude.ai login usually can't start a session. One that does start can run without server-managed settings, while still applying endpoint-managed settings on the device. To block starts on cached or absent settings, set `forceRemoteSettingsRefresh: true` in endpoint-managed settings.